Ask Aya, the Claude-based tool of the National Domestic Workers Alliance (NDWA), has guardrails that the NDWA team built so that it does not stray into the unauthorized practice of law or sensitive immigration questions. It refers workers instead to attorneys, local affiliates, or NDWA's fully staffed worker experience team. Anthropic's case study identifies the tool's behavior in high-stakes moments as the hardest evaluation work.